On his first week maintaining a clinic scheduling tool, a contractor finds an empty line in the project's configuration for the value that checks signatures on Zoom's event messages. Nobody wrote down where that value comes from.

The empty line is `ZOOM_WEBHOOK_SECRET`. The Zoom plugin, a partner-built Claude plugin in the anthropics/knowledge-work-plugins repository, gives its location in the environment-variable reference of its webhooks skill: Zoom Marketplace -> Event Subscriptions -> Secret Token. The contractor opens Zoom Marketplace, goes to Event Subscriptions, and copies the value labeled Secret Token.

He cannot skip the step, because the plugin lists this variable as required. It is used for HMAC signature verification of webhook payloads, the event messages that Zoom delivers to an app. The plugin also says to keep the secret in server-side secret storage only, so that is where the copied value goes.